A physics student runs his simulations inside WSL on a Windows laptop. Claude Code keeps reporting `Unable to connect to API` there, which puzzles him, because this test from the same shell succeeds:

```bash
curl -I https://api.anthropic.com
```

When `curl` reaches the Claude API and Claude Code still can't, the cause usually sits between the runtime and the network rather than in the network itself. On Linux and WSL, one place to look is the resolver configuration, which lists the nameservers used to look up host names:

```bash
cat /etc/resolv.conf
```

He is checking that file for a nameserver that can't be reached. The check applies to any Linux machine, but WSL deserves particular suspicion because it can inherit a broken resolver from the Windows host it runs on.